**Three sample lines from `prefix_diff.py`**

`prefix_diff.py` takes two Claude API requests from the same conversation and prints attribution lines. It serves migrations to preserved thinking, where models such as Claude Fable 5.1 and Claude Haiku 5.5 lose `thinking` blocks that follow an edit to sent history.

```
system[0] changed at char 78
messages[0] (user) content[0] (text) changed
messages[2] (user) content[1] (text) removed
```

The first reports a system prompt that differs, the second an altered opening message, and the third a content block that vanished. Every line stands for one edit, with one site in the request-building code behind it.